**Q: We have a bunch of internal APIs and I'd love a single front door for Claude Tag instead of wiring up each one. What fits?**

Use the Gateway connection type in Claude Tag's Federated agent access. A gateway is a service you run. It verifies the signed identity token that Claude presents, maps the agent to permissions, and forwards the request to your internal systems with credentials that you hold. It is the type to pick when you want one entry point in front of internal APIs. Anthropic's sample gateway at `github.com/anthropics/claude-tag-wif-gateway-sample` is a starting point for building yours. Your gateway must check that each token's subject belongs to your organization, and Anthropic doesn't review the gateway you run.